Tekton was created by Holly Tang and Austin Burgess, who met at a Code with Claude event a month before the Claude Opus 4.8 Build Day hackathon. Tang, a designer who has been helping with Burgess's startup Pearl, had prototyped a single 3D building reconstruction, and Burgess scaled it to work on any building end to end. They built in stages, first getting the Notre-Dame spire rendering at scale, but time ran out before the full cathedral was done. As of June 2026, they wanted to make Tekton open source for museums, historians, nonprofits and governments.